When a platform shows a zero for a client's alternative investment, that is a different thing from the platform not reporting the figure at all. Likewise, when a read of a platform comes back empty, the emptiness is itself an answer and not a hole for Claude to fill. Both rules govern how Claude handles data in the alts-brief skill, the pre-meeting alternative-investments workflow in Anthropic's Claude for Financial Advisors plugin.